**I'm building a parcel dispatch feature on Voila. If I install the Voila API plugin, what does Claude get to know?**

According to its Claude marketplace listing, the Voila API plugin equips Claude with knowledge in three areas: Voila's REST API schemas (the defined shapes of its data), its shipment workflows, and its courier management capabilities. The listing names six topics that this knowledge covers: shipment creation, real-time tracking, manifesting, collections, webhooks and pricing. For a dispatch feature, that means you can ask Claude about creating a shipment and following it in real time, and also about webhooks, which are calls sent to your system when an event occurs. The listing describes this knowledge as "comprehensive".